**A conversation about thinking settings in a Claude tutoring app**

*Priya:* Students see a blank screen before the answer starts. Can we switch off up-front thinking on the Claude API, the reasoning that the model does before it writes anything visible?

*Marco:* Possibly. That setting targets time to first visible output. Do our replies open with a long think? It helps only in that case, and answers can get worse, so we would run the eval, our scored set of questions.

*Priya:* Is it available everywhere?

*Marco:* No. It depends on the Claude model. Some accept a setting for thinking off, or for up-front thinking off, and do so at some effort levels. Others reject it. We have to check our model together with the effort level we send, effort being how many tokens the model spends on its work.

*Priya:* We already raise effort for hard questions using the per-message form, which changes effort between user turns and keeps the cache.

*Marco:* Then there is a catch. Both thinking-off settings may be incompatible with per-message effort. If they don't combine for us, we choose one or the other.

*Priya:* What about turning thinking off completely?

*Marco:* The same compatibility check applies, and I would add a column to the results. Without thinking, some models reason in the visible reply. Students would read a longer answer, and a latency figure alone would not explain why. We track output tokens next to seconds.

*Priya:* So we confirm model support, confirm the effort combination, and then measure quality, timing and output tokens.